**How Claude authenticates to BigQuery without seeing the key**

When Claude queries BigQuery from Claude Tag, its requests are authenticated, yet the Google Cloud service-account key never goes to the model or into the sandbox. The key is traded for an access token, and that token is added at the network boundary. Keeping the uploaded key, making the exchange and injecting the token for the Claude Tag BigQuery connector are all the work of Agent Proxy.